**Declaring and updating a Datadog incident**

Opening an incident through the Datadog API means sending a `data` object of type `incidents` whose attributes include a `title`, a `customer_impacted` flag and `fields`. Severity is one such field, for example:

```json
{"severity":{"type":"dropdown","value":"SEV-3"}}
```

Later field edits and state transitions use `PATCH /api/v2/incidents/{id}`. The datadog-api skill in Anthropic's claude-tag-plugins repository warns that these are unstable/beta endpoints whose shapes may shift, a caution that also covers the create call, `POST /api/v2/incidents`.